`/campaign-plan`, a command in the Marketing plugin for Claude, generates a full campaign brief. The brief sets out objectives, audience, messaging, channel strategy, a content calendar and success metrics. Planning a product launch is one intended use of the command, and planning a lead-gen (lead generation) push or an awareness campaign are others.